The IAM principal you sign in with to set up Enterprise Frontier Safeguards (beta) on Claude Platform on AWS needs permission to set up storage, and it can get that in two ways. `AnthropicFullAccess` already includes the permission. Alternatively, a policy of your own allows ten `aws-external-anthropic` actions on `Resource: "*"`: six for storage destinations, one for approved programs, two for the new-workspace policy, and one for the Compliance API setting. Include all ten even if the page "IAM actions for Claude Platform on AWS" doesn't list them.